**I was told a session's resources are fixed by whatever went into `resources:` at creation. Still true for Claude Managed Agents?**

No. Resources, the items such as files that are attached to a session, can be changed after the session is created. The Claude PHP SDK offers `add`, `list` and `delete` on the beta `$client->beta->sessions->resources`. To attach an already uploaded file to an open session:

```php
$resource = $client->beta->sessions->resources->add(
    $session->id,
    type: 'file',
    fileID: $file->id,
);
echo "{$resource->id}\n"; // "sesrsc_01ABC..."
```

The returned resource has its own ID, starting with `sesrsc_`. Keep it, because `delete` uses that ID to detach the resource. `list($session->id)` shows what the session currently has attached.